# Decision Guide: What the product-legal Interview Does With an Existing Config

The `cold-start-interview` skill in the `product-legal` plugin (Anthropic's repository anthropics/claude-for-legal) chooses its path by reading the plugin's config file. That file, where the finished practice profile is saved, is `~/.claude/plugins/config/claude-for-legal/product-legal/CLAUDE.md`. Missing parent directories are created on writing, and the section layout comes from the template at `${CLAUDE_PLUGIN_ROOT}/CLAUDE.md`.

## Which state is the file in?

| State of the config file | What Claude is told to do |
|---|---|
| It does not exist | Start the interview. |
| It contains `<!-- SETUP PAUSED AT: -->` | Greet the user and offer to resume from that section. |
| It has `[PLACEHOLDER]` markers and no pause comment | Treat the template as never completed; offer to start fresh or to resume where the placeholders begin. |
| It is populated, with neither placeholders nor a pause comment | Skip, unless `--redo` was given. |

## Is there a profile at the old location?

The skill also has a migration step for the old cache path:

```
~/.claude/plugins/cache/claude-for-legal/product-legal/*/CLAUDE.md
```

When a populated CLAUDE.md, one free of `[PLACEHOLDER]` markers, sits there and none is at the config path, Claude is to copy it across and show the user what was migrated.

## Which invocation fits?

- For setup, run `/product-legal:cold-start-interview`.
- To be interviewed again despite a populated config, add `--redo`.
- To re-probe connectors and nothing else, add `--check-integrations`.